**Does parallel work multiply `active_seconds` in Claude Managed Agents?**

*My multiagent session runs three threads at once. I assume `active_seconds` adds up each thread's time, so my runtime triples?*

No, that assumption overstates it. In the Managed Agents `session.usage` event, which reports a session's cumulative usage, `active_seconds` counts overlapping time from concurrent threads only once. If three threads are all active during the same stretch of time, that stretch enters the session figure a single time, not three times.

This matters for cost because `active_seconds` is the number that session runtime cost is priced on. Each thread also reports its own `active_seconds` in its `usage`, but adding those values would count the overlap repeatedly. Use the session-level `active_seconds` when you estimate runtime charges.